# Troubleshooting SSH sessions in Claude Desktop v18.19841.1

Use this entry when Code sessions on an SSH host behave differently after the Claude Desktop update of 2026-12-01.

## Sessions won't start, or the computer can't reach them

*Likely cause:* the release raised the Claude Code version that SSH hosts need to 2.1.334. This affected organizations that install Claude Code on their hosts themselves or serve it from their own mirror.

*Fix:* add 2.1.334 to the hosts or the mirror. It was meant to be in place before computers updated.

## Claude's file tools can't change a folder

*Likely cause:* the folder's entry in `allowedWorkspaceFolders` has `mode` set to `ro`. The app began refusing changes by Claude's file tools to such folders where Claude Code managed settings apply, on a Linux or macOS SSH host or on the computer itself.

*Fix:* if Claude should edit the folder, change its `mode` to `rw`.

## A listed folder stopped working

*Likely cause:* the folder in `allowedWorkspaceFolders` is a symbolic link on the SSH host, and the release changed the setting's behavior there.

*Fix:* check where the link leads, and list the project folders at that location.

## The connection dialog shows Password saved unexpectedly

*Likely cause:* the SSH connection dialog started showing Password saved and Forget any time a password is saved for the connection. A password kept after the organization turned saved SSH passwords off also appears this way.

*Fix:* select Forget, which deletes the password.